**Q: Creating a Zoom meeting through the API is just `POST /meetings`, isn't it?**

It isn't. The Zoom Meetings API creates and lists meetings under a user, so the path includes a `{userId}`. The create call is `POST /users/{userId}/meetings`, and its operation ID, the call's name in Zoom's OpenAPI document, is `meetingCreate`. Two listing calls share the same prefix:

```
POST /users/{userId}/meetings            meetingCreate
GET  /users/{userId}/meetings            meetings
GET  /users/{userId}/upcoming_meetings   listUpcomingMeeting
```

A `GET` on the create path lists meetings, and `upcoming_meetings` lists the upcoming ones. These paths are relative to `https://api.zoom.us/v2` and appear under the Meetings tag in the Meetings reference of the partner-built Zoom plugin for Claude, in anthropics/knowledge-work-plugins. Confirm the exact scopes on the Zoom API Hub operation page before implementation.